**Briefing: Ramp's reported results with Claude Code**

**Subject.** Ramp is the customer that Anthropic features in its article "Fix software bugs faster with Claude," dated October 28, 2025, under the heading "Real results: Ramp's faster incident resolution." The company uses Claude Code, Anthropic's command line tool for agentic coding, to accelerate delivery across hundreds of services.

**Reported figures.** Anthropic lists three results for Ramp:

- More than 1 million lines of AI-suggested code in 30 days
- An 80% reduction in incident triage time
- 50% weekly active usage across engineering teams

Each number measures something different. The first counts code output, the second tracks time spent on incidents, and the third shows adoption among engineering teams.

**Statement.** Austin Ray, Senior Software Engineer, is quoted alongside these results: "When we discovered Claude Code, our teams immediately recognized its potential and integrated it into our workflows."

**The workflow Anthropic describes.** The same article explains in general terms how a developer debugs with Claude Code once it is installed. The developer describes the issue, then works with Claude to analyze the entire codebase, trace problems across multiple files and implement targeted fixes. In Anthropic's account, the investigation falls to Claude Code while the developer stays focused on building. This description is addressed to readers getting started with the tool and is separate from the account of Ramp.